`CreateMemoryStore` authorizes `POST /v1/memory_stores` on Claude Platform on AWS, and five sibling AWS IAM actions cover the remaining store-level routes. `ListMemoryStores` allows `GET /v1/memory_stores`. `GetMemoryStore`, `UpdateMemoryStore` and `DeleteMemoryStore` allow GET, POST and DELETE respectively on `/v1/memory_stores/{id}`. `ArchiveMemoryStore` allows `POST /v1/memory_stores/{id}/archive`. All six carry the service prefix `aws-external-anthropic`, as in `aws-external-anthropic:ListMemoryStores`.